**Seeing when a new admin API key was made**

The creation of an admin API key is logged in the Claude Compliance API's activity feed, and the record points to the new key by its tagged ID. That key identifier is stored in `admin_api_key_id`, which is separate from the activity's own `id`. To list just these creation events for the authenticated tenant, filter the activities endpoint by the type `admin_api_key_created`:

```
GET /v1/compliance/activities?activity_types[]=admin_api_key_created
```